The Etherscan connector gives Claude three tools for smart contracts. `get_contract_source` reads verified contract source code, `get_contract_abi` reads the contract's ABI (application binary interface), and `get_contract_creation` finds who created the contract and the transaction that created it. The connector's listing qualifies the source code and ABIs that Claude can read with the word "verified."